A sandboxed Claude Code command becomes able to write shell startup files if a developer extends the writable paths to their home directory. Managed settings don't lock that list, because `sandbox.filesystem.allowWrite` merges entries from every scope, including the developer's. Which hooks run is determined by `allowManagedHooksOnly`, not by the hook URL list. The Claude Code HIPAA settings example README tells administrators to regard managed values as defaults for three merging lists: `sandbox.filesystem.allowWrite`, `sandbox.excludedCommands`, and `allowedHttpHookUrls`.